**Q: I thought the litigation hold support in Anthropic's `/legal-response` skill only meant the first notice to custodians. Is there more to it?**

Yes, the first notice is one of four. The `/legal-response` skill in Anthropic's Legal Productivity Plugin divides discovery holds, also called litigation holds, into these sub-categories:

- the initial hold notice to custodians, the people who need to preserve material
- the hold reminder, or periodic reaffirmation
- the hold modification, for a scope change
- the hold release

All four sit under the skill's "Discovery Holds (Litigation Holds)" response category, and the inquiry type for litigation hold notices is `hold` or `discovery-hold`. The skill does not provide legal advice, and it says qualified legal professionals should review generated responses before they are sent.